Handing Claude a full job and getting it back finished is delegation, and it differs from trading messages in a chat. The job might call for gathering context, analyzing it, producing files and using tools; the person states the outcome they want, and Claude handles planning, execution and delivery. This shift toward delegating is the central idea behind Claude Cowork in the Claude desktop app.